**Override still names the old model. Harmless?**

*Our session-creation code in Claude Managed Agents sets its own model instead of using the agent's. I've migrated the agent and left that line alone. Problem?*

Yes. Code that overrides the model when it creates a session needs the new model, along with its settings, in that override as well. Once the old model is retired, a request whose session override names it returns a 400 error, even though the agent itself has been updated.

The mechanism also works in your favor. In Claude Managed Agents (beta), an override that names a supported model replaces the agent's retired model for that session. That applies only to the session created with the override; the agent definition still needs its own update.